**Matching a vendor's MSA and DPA to the signed contract**

During a vendor risk review in Claude Cowork, a reviewer may want the vendor's master services agreement (MSA) and data processing agreement (DPA) matched to the record that was actually signed. Claude can do that matching when it has access to the place where executed contracts are stored. For companies that store them in Ironclad, the way to enable it is to connect the Ironclad connector, an optional step.